A head of IT at a manufacturer has typed tentative usage limits for Claude Enterprise into a spreadsheet. He can't approve the money, and he suspects that bare numbers will be sent back with questions.

His spreadsheet is the start of the Spend decision, which covers caps and escalation. In a Claude Enterprise rollout, Spend involves the Owner and those who can commit budget for the rollout, for instance a finance partner or the executive whose line item it is. It is one of the two decisions, along with Visibility, that usually land with someone other than the Owner.

The budget holder needs two things from him: the proposed caps and the usage story behind them. He should therefore add, beside each cap, the usage that explains the figure before booking the meeting.